A fleet-maintenance software company is deciding whether to keep calling Claude through Amazon Bedrock or move to Microsoft Foundry. Its developer relies on a routine that tries each token-spending level before a release, and wants to know whether the routine is experimental or tied to one platform.

The routine is comparing effort levels, where effort sets how many tokens Claude spends on a response. It has stable status, and it is stable on each of these platforms:

- Claude API
- Claude Platform on AWS
- Amazon Bedrock
- Amazon Bedrock (bedrock-runtime)
- Microsoft Foundry
- Claude Models on Google Cloud (Anthropic managed)
- Claude Models on Google Cloud (Google managed)

Both candidates are on the list, so the comparison is available whichever one the company picks. It is also ZDR-eligible, though restrictions apply to Covered Models. The levels available still depend on the Claude model, so the developer should remove any that the model lacks.